Tomás buys services for a chain of dental clinics and is sizing up a new scheduling supplier. His usual method is one tab for prices, another for worries, and a gut call at the end. He wants a single evaluation that weighs the money and the risk and says what to do.

The Operations plugin for Claude includes a skill named `/vendor-review` that evaluates a vendor in three parts: a cost analysis, a risk assessment and a recommendation. It differs from `/risk-assessment`, another skill in the same plugin, which identifies, assesses and mitigates operational risks by scoring likelihood and impact. Because Tomás wants cost considered and a recommendation at the end, `/vendor-review` is the closer match. He adds the Operations plugin and opens `/vendor-review` in Claude. The plugin might not be available yet if his admin manages plugins.